**Recent treatments and infections that can rule out enrollment**

A systemic infection needing IV antibiotics can exclude a participant, as can active hepatitis B/C (the protocol states testing and what counts as controlled) and HIV, though controlled HIV may be accepted. Treatment history can exclude someone too: major surgery, radiation to the target, immunotherapy or biologics in the recent past, recent chemo, targeted or investigational agents with a stated washout interval, or having already received the same or a similar intervention. Claude draws these from exclusion categories A and B of the clinical-trial-protocol skill in Anthropic's GitHub repository anthropics/healthcare.